`context_window`, `speed` and `inference_geo` are conditional grouping dimensions when deriving realized Claude API rates from Anthropic's Usage and Cost Analytics API. Add each one where prices differ by it. They come on top of `model` and `service_tier`, which are always part of the grouping for this calculation. Whatever set is chosen goes on both reads, `GET /v1/organizations/analytics/cost` and `GET /v1/organizations/analytics/usage`, so that every cost row has a token row with the same dimensions to be divided by.